Getting a directory listing for a plugin that Claude assembled for you starts with retrieving its files. The place to get them is the same conversation where the plugin was made, whether that happened in claude.ai or in the Claude desktop app. Once you hold the files, you submit them to Anthropic's directory through the ordinary plugin submission route. This applies to plugins, meaning bundles of skills, commands, and connectors, that you made by choosing Create with Claude from the **Add** menu and saved to your account.